**Q: What does the pre-meeting skill do when one of my systems, say Orion, isn't connected?**

It follows the Connector Placeholder Convention, defined in the onboarding skill of Anthropic's Claude for Financial Advisors plugin. Claude is told to look for the system's tools first and not to guess a prefix like `mcp__orion__*`, since real connector tool names use opaque prefixes. If the tools are absent, it says:

```
This is where I'd pull [data] from [system], but it isn't connected in this session. You can connect it from your connector settings
```

Claude then offers a manual fallback (paste, upload an export or skip) and keeps going. The custodian and the research platform are exceptions: when unconnected, they are omitted and nothing is pasted in their place.